**What's the neatest way to get from a `BetaToolUseBlock` to running my Java code?**

*I have years of Java behind me but I'm new to Claude tool use, and I'd like a small typed dispatcher.*

In the Anthropic Java SDK's beta Messages API, a `BetaToolUseBlock` represents one tool call from Claude. Its `input(Class<T>)` method parses the call's JSON parameters into an instance of the class that defines the tool. Check `name()` first, parse next, and then invoke your own method on the populated object. Here `GetWeather` is the tool class, `execute()` is a method you wrote on it, and `Weather` is your result class.

```java
private static Object callTool(BetaToolUseBlock toolUseBlock) {
    if (!"get_weather".equals(toolUseBlock.name())) {
        throw new IllegalArgumentException("Unknown tool: " + toolUseBlock.name());
    }

    GetWeather tool = toolUseBlock.input(GetWeather.class);
    return tool != null ? tool.execute() : new Weather("unknown");
}
```

The last line guards against a `null` result from `input()`.